When a Zoom Phone request fails, an error message that names the endpoint and carries the HTTP status shows which call broke. Checking `res.ok` right after the fetch produces such a message, while the OAuth access token travels in the `Authorization` header:

```javascript
const res = await fetch(`https://api.zoom.us/v2/phone/call_history?${qs}`, {
  headers: { Authorization: `Bearer ${accessToken}` },
});
if (!res.ok) throw new Error(`call_history failed: ${res.status}`);
```

That code comes from `getCallHistory`. Its counterpart `getCallElement` sends an identical header and throws `call_element failed: ${res.status}` instead. Both belong to the Phone API Service Pattern example in the Zoom plugin of Anthropic's knowledge-work-plugins repository.